**A slide deck with a marking that never shows up**

A marketing agency's developer tests a file inventory script against the Compliance API. He marks a PowerPoint deck as Confidential, attaches it to a claude.ai chat that has code execution off, and finds no classification in the results. He suspects a bug in his parser.

The parser may be fine. The Compliance API reports Microsoft Purview sensitivity labels (MIP labels), in beta for Claude Enterprise organizations, but some content that reaches Claude only as text carries no labels there. Examples include:

- Text from Claude connectors.
- Word and PowerPoint files in a project on claude.ai.
- Word and PowerPoint files in a chat with code execution off.

His test deck matches the third example, so no labels appear for it in file metadata, chat messages, or the Activity Feed. The inventory script should record such content as having an unknown label. An empty `purview_sensitivity_labels` field says nothing about whether the original deck was labeled.